To line up a label and a number in his Claude Code pane, Kwame padded one string with spaces. It became awkward once he wanted to put a button on the same line.

Layout in a mod is the job of `Box`, a flex container that works on every surface and arranges its `children` in a row or a column. In a JavaScript `ui.render` hook, with `addOne` as his own callback:

```javascript
const { Box, Text, Button } = $.ui.resolve(e)
return Box({
  flexDirection: 'row',
  columnGap: 2,
  children: [
    Button({ key: 'more', label: 'Add one', onPress: addOne }),
    Text({ children: ['Count: 0'] }),
  ],
})
```

Layout props include `flexDirection`, `borderStyle`, `width`, and `overflowX`, which needs Claude Code v2.1.326 or later. Spacing props such as `columnGap` and `padding` accept a number or a step name from `'xs'` to `'xl'`. Step names need v2.1.299 or later, and on an earlier release a tree containing one doesn't draw.